`client.Files.GetMetadata` and `client.Files.Download` fetch different things about a file in the Anthropic Go SDK. `GetMetadata` sends GET /v1/files/{file_id} and returns `(*anthropic.FileMetadata, error)`. `Download` sends GET /v1/files/{file_id}/content and returns a raw `(*http.Response, error)`. Each takes a context, the file ID as a string, and its own query type.

```go
// Signatures
client.Files.GetMetadata(ctx context.Context, fileID string, query anthropic.FileGetMetadataParams) (*anthropic.FileMetadata, error)
client.Files.Download(ctx context.Context, fileID string, query anthropic.FileDownloadParams) (*http.Response, error)
```